Fallback credit is applied by the Claude API on the developer's behalf when a request uses server-side fallback, the beta feature that retries a refusal on another model. It appears on the fallback attempt's entry in `usage.iterations` as cache reads in place of cache writes, and it can be zero. A turn served by sticky routing, which skips the first model on later turns, receives no fallback credit.